**Mid-conversation system messages as reports of observed state**

Mid-conversation system messages, entries with `role: "system"` added partway through `messages` in the Claude Messages API, can report changes that the application itself notices. Typical cases are files modified on disk, a user flipping an auto-approve setting, a different set of available tools, or a remaining token budget that has dropped under a threshold. Sent in the system role, such news reaches a supported model like Claude Opus 5.6 as an operator-level fact rather than as something the end user said.